Whether a decision made by a Model Context Protocol (MCP) group is binding depends on which kind of group made it. A non-binding outcome reached by rough consensus comes from an interest group. A binding one comes from a working group, and it binds only within that group's scope. To reach it, the working group first tries lazy consensus, in which silence is consent, next holds a vote, and finally escalates.